An integration that keeps sending the same parameters and reading the same response fields can count on those inputs and outputs staying in place, provided it stays on one Claude API version. Code that uses the Claude API the way the API reference documents it is generally safe from breakage by Anthropic. This protection is tied to the version selected in the `anthropic-version` request header, for example `2026-10-21`, and it does not stop Anthropic from making additive changes inside that version.